A statistics tutoring app should show students the working behind each answer, but its developer displays only the final prose and wonders where the commands went. When a Messages API request includes the code execution tool, Claude's sandbox for Bash commands and file operations, the steps are already in the response.

The content alternates between `server_tool_use` blocks, which hold the commands Claude ran, and the tool result blocks for those commands. Claude's text follows them. The app can render the commands and results as a worked solution above the explanation.

There is also a `container` object at the top level of the response. Its `id` identifies the sandbox that ran the commands, and it can be reused in later requests. With the Python SDK, `print(response.to_json())` displays the whole structure, which helps when writing the rendering logic.